**Recognizing a successful Plugin deletion**

HTTP status 200 with a body like the one below confirms that a Claude Enterprise organization's call to Delete Plugin (`DELETE /v1/organizations/plugins/{plugin_id}`, in the Plugins API) succeeded:

```json
{"id": "plugin_01JyHfbRkZvD1gW7oTqXc3Ne", "plugin_id": "plugin_01JyHfbRkZvD1gW7oTqXc3Ne", "type": "plugin_deleted"}
```

The value of `type` never varies from `plugin_deleted`. The ID of the removed Plugin appears in `plugin_id` and again in `id`, a deprecated duplicate. This response shape is named the `DeletedPlugin` object.